Run is the production phase of the openshell-policy quickstart in anthropics/claude-quickstarts, which holds Claude Managed Agents sessions in NVIDIA OpenShell sandboxes to a signed ceiling on network access. In this phase CI runs `agentpolicy check` on every change to `policy/`, with the real prover on `PATH`; the repository's `.github/workflows` installs it pinned by checksum. The dispatcher proves each sandbox inside the ceiling before its worker starts. The audit collector keeps running, and its records are the evidence of what the agent did reach.